**Is that $2,500 or $25?**

Samuel, a finance analyst at a staffing firm, receives an export of the company's agent jobs from engineering. One row shows a spending figure of 2500 USD for a simple daily report, and he flags it as far too high.

The figure has been misread. The export comes from List Deployments (`GET /v1/deployments`) in the Claude API's Managed Agents beta, where Anthropic's example response gives a deployment's `budget` this shape:

```json
"budget": {
  "max_list_cost": {
    "amount": "2500",
    "currency": "USD"
  },
  "type": "limit"
}
```

The `amount` inside `max_list_cost` is a string counted in cents, so "2500" is $25, just as "500" is $5. Samuel asks engineering to parse the string as a number and divide by 100 before displaying dollars.